An engineer at a game studio is scripting the setup and teardown of the places where build-testing agents run. She wants the nightly job to create and retire them but never remove one outright.

Claude Managed Agents calls these resources environments, and Claude Platform on AWS gives each top-level operation its own AWS IAM action:

| Route | Action |
| --- | --- |
| `POST /v1/environments` | `CreateEnvironment` |
| `GET /v1/environments` | `ListEnvironments` |
| `GET /v1/environments/{id}` | `GetEnvironment` |
| `POST /v1/environments/{id}` | `UpdateEnvironment` |
| `POST /v1/environments/{id}/archive` | `ArchiveEnvironment` |
| `DELETE /v1/environments/{id}` | `DeleteEnvironment` |

Because archiving and deleting are separate actions, she can grant `aws-external-anthropic:CreateEnvironment` and `aws-external-anthropic:ArchiveEnvironment` while leaving out `DeleteEnvironment`. Every environment route, including those under `/v1/environments/{id}/work`, is a CloudTrail Data event.